The **Beta token** shown on a Claude Enterprise research preview MCP tunnel's page differs from setup and connect tokens in one practical way: it offers no **Revoke** option. When it could be exposed, an Owner (the Owner or Primary Owner role) rotates it instead. Rotation disconnects the tunnel clients that use that token. The Owner's job also includes contacting your organization's Anthropic account team.